**What should the top of my setup script look like?**

*New to this. I'm writing a shell wrapper that will run either `ant` commands or a TypeScript program to connect our Google Cloud Storage bucket. How do I prepare the environment first?*

Two lines cover the environment setup for Enterprise Frontier Safeguards (EFS) customer-owned storage, which is in beta:

```bash
export ANTHROPIC_AUTH_TOKEN="<your org:admin access token>"
unset ANTHROPIC_API_KEY
```

The first line gives the `ant` CLI or the Anthropic SDK an access token with the `org:admin` scope, which must belong to an account with the admin role. The second line matters because the CLI and the SDKs send the API key when both variables are set. Since the token is short-lived, replace its value whenever a request returns a 401 error.